**Q: I always read 404 as "bad file ID". Could it mean something else when I download a file from code in a `limited` sandbox?**

Yes, it can point to the key's owner. In Claude Managed Agents (beta, header `managed-agents-2026-04-01`), file upload and download requests from a `limited` cloud sandbox return 404 when the key belongs to an organization other than the session's. Other Files API requests made with such a key return 403, so the same cause shows up under two status codes. Both errors reach sandboxes in stages from December 14, 2026. If an upload or download gets a 404 from that date on, check which organization owns the key that the sandbox code uses.